# Troubleshooting: the Claude Platform OAuth code exchange failed

**Applies to:** Claude Platform OAuth (beta), requests to `https://auth.claude.com/v1/oauth/token` with `grant_type` set to `authorization_code`.

**Symptom:** The person approved your app and the callback delivered an authorization code, but trading that code for tokens returned an error. Look up the `error` string below, and note whether the attempt consumed the code.

### `invalid_grant`

Check these causes:

- The code expired (it lasts 5 minutes) or was already used.
- The person who approved has since signed out.
- The `redirect_uri` or the PKCE `code_verifier` doesn't match the code. A mismatch uses up the code, so resending it with corrected values won't succeed.
- The customer approved again with the same scopes while their connection has a refresh token.

A token refresh can return `invalid_grant` too, so record which grant type produced it.

### `invalid_scope`

If the `billing:attribution` scope was removed from your app, the exchange fails with this error and the code is used up. The error has two other causes: a scope that isn't allowed for the app, and a refresh of a billing connection that included a `scope` parameter.

### `unauthorized_client`

Your app isn't set up for this request. The failed attempt uses up no code and revokes no refresh token.

### `user_profile_already_linked`

Something changed between the approval and the exchange: the user profile or the customer's organization was linked another way during that gap. This is the token endpoint's version of an error that also appears on the redirect. There it means that the organization is already linked to your app through a different profile, or the profile through a different organization.